**Using pipes, `&&`, and redirects in a Claude Code hook**

Pipes, `&&`, redirects, globs, and variable expansion in a Claude Code command hook all need a shell to interpret them. Leaving out the `args` field provides one, since the whole `command` string then goes to `sh -c` on macOS and Linux and to Git Bash on Windows, with PowerShell used when Git Bash isn't installed. A hook written this way is in shell form. The redirect below relies on it:

```json
{
  "type": "command",
  "command": "echo 'Memory operation initiated' >> ~/mcp-operations.log"
}
```